Some months back, a colleague at an aquarium-monitoring startup quoted a figure of about six dollars per attempt for a two-model coding setup. A new hire wants to know where it came from before reusing it.

It describes an advisor pairing, in which an executor model works the task and consults an advisor model. On August 24 to 25, 2026, Anthropic ran a Claude Opus 5 executor with a pre-release snapshot of Claude Fable 5.1 as advisor on its internal agentic-coding benchmark. The pairing averaged about two consultations per attempt, cost $6.21 USD per attempt, and was the most accurate configuration measured at the time.

Consultations cost $2.47 USD. The executor spent $1.26 USD less than Claude Opus 5 alone at its default effort, which paid for about half of the advice. A later pairing with a Claude Opus 5.5 executor saved almost no executor cost.